# Briefing: the CAD connection behind design-space-explore

**Subject.** design-space-explore is a Claude for Manufacturing skill that generates variants of an engineer's existing CAD model. This briefing covers how it connects to CAD and what it records.

**Requirement.** Autodesk Fusion must be running on the desktop with the document open. No other CAD backend is supported, and the skill offers no file-only path. If Fusion is not connected, the skill does not fall back to a degraded mode. It reports exactly what is needed.

**How the connection works.** Fusion is driven through command-based operations on the live geometry of the open document. The connection is desktop only and has no server-side fetch path. When the document is not open on the user's machine, there is nothing for the skill to act on.

**Structure.** The skill has a single CAD implementation, Fusion, sitting behind a single interface. That interface is described in `reference/cad-adapter.md`, a file that also covers the connector behaviors that break a naive script.

**What is recorded.** For each variant the skill captures the parameter values, mass, volume, bounding box and every other property the model computed. It produces a manifest, the handoff document describing the variants, in the shape that the `trade-study-report` skill consumes.

**Room for a second connector.** The manifest carries the backend under the name `cad_backend`. Recording it lets a second CAD connector drop in later without a change to the contract.